Priya, a backend developer, opens VS Code on a freshly set up Linux workstation and tries to start Claude Code from the editor. It doesn't start, and she reads this:

```text
The Claude Code program for this computer, the Linux (linux-x64) build, could not be found.
```

The message comes from the Claude Code VS Code extension. The extension carries a bundled copy of Claude Code, and when it looked there, it found none built for her computer. The build named in the message, here Linux (linux-x64), is the one her computer needs.

Inside a conversation, the same error can be worded differently:

```text
Claude Code couldn’t start. The program for this computer, the Linux (linux-x64) build, couldn’t be found. Try reinstalling the extension.
```

When the message doesn't say which build the extension holds, Priya reinstalls it from the Extensions view. When it does say, she installs the package made for the build her computer needs.